**Could someone show the whole refusal fallback handler setup in C#, including the `using` line? I can't find the type.**

The namespace is `Anthropic.Helpers`. The handler names a fallback model for refused requests and is the Anthropic C# SDK's option on platforms where the server-side `Fallbacks` beta isn't documented, meaning anywhere except the Claude API and Claude Models on Google Cloud (Anthropic managed).

```csharp
using Anthropic.Helpers;

var client = new AnthropicClient {
    Handlers = [new BetaRefusalFallbackHandler { Fallbacks = [new("claude-opus-4-8")] }]
};

var fallbackState = BetaFallbackState.Create();
using (fallbackState.Use())
{
    // calls for this conversation
}
```

The sample uses `AnthropicClient`; set `Handlers` on your platform's client in the same way. State is per conversation: make it with `BetaFallbackState.Create()` and scope it with `Use()`. A `claude-sonnet-5-5` request that sends `between_tools` can't use the handler.